When one confidential-client app in the Claude Console does double duty, a different set of test-and-publish steps takes over, while everything required for signing users in stays in force. A developer of such an app therefore works from two sets of instructions: the billing process for testing and publishing, and the rules of Sign in with Claude (beta) for sign-in. The option that causes this split is Linked billing.